**Predict the result: a short exercise with the Anthropic Go SDK**

Read the code, answer each prompt, then compare with the answers. The `Foo` types are made up and stand in for any endpoint's types in the Anthropic Go SDK, the Go library for the Claude API.

```go
params := FooNewParams{
	ID: "id_xxxx",
	Data: FooNewParamsData{
		FirstName: anthropic.String("John"),
	},
}
client.Foo.New(context.Background(), params, option.WithJSONSet("data.last_name", "Doe"))
```

1. Which values come from typed fields, and which one doesn't?
2. What does the dot in `"data.last_name"` do?
3. How else could an undocumented field get into the body?
4. For a real response struct `message`, returned by `client.Messages.New()`, how do `message.RawJSON()` and `message.JSON.ID.Raw()` differ?

**Answers**

1. `"id_xxxx"` and `"John"` are set through the struct. `"Doe"` comes from the request option and has no typed field behind it. One call carries both kinds of input.
2. The string is an sjson path (the syntax belongs to github.com/tidwall/sjson). The dot steps into the `data` object, where `last_name` is set to `"Doe"`.
3. The params struct has a `SetExtraFields` method, which is the alternative to `option.WithJSONSet()` for the JSON body. A parameter bound for the query string uses `option.WithQuery()` instead.
4. Both return raw JSON as a string, but their scope differs. `message.RawJSON()` covers the entire response. `message.JSON.ID.Raw()` covers a single property, the ID, which the struct defines and therefore lists under `JSON`.